The IP allowlist (beta), which limits a Claude organization to trusted IP ranges, extends to two organization APIs: the Admin API and the Compliance API. The coverage has a condition, namely that the call uses a key that covers only this organization. The rule is the same for Claude Platform organizations and for Claude Enterprise organizations.